Stripping a setting from one Claude Managed Agents session works without restriction for two fields, the system prompt (`system`) and the skills (`skills`). The tool list can't be emptied while skills remain in effect, and the MCP server list can't be emptied while an `mcp_toolset` in the effective tools references one of the agent's servers; both attempts return 400. The model can't be removed at all, and trying gives 400 `agent_model_required`. To clear a field, send `null` (or `[]` for a list) in `agent_with_overrides`, as in this Python call:

```python
session = client.beta.sessions.create(
    agent={"type": "agent_with_overrides", "id": agent.id, "system": None, "skills": []},
    environment_id=environment_id,
)
```